**`api_key_ids`, `workspace_ids`, and `models[]` are not validated**

`api_key_ids` and `workspace_ids` (their Python SDK names) and `models[]` filter results in Claude's beta Usage and Cost Analytics API, and each list takes up to 100 values. A value that corresponds to nothing, such as an unknown key ID, an unknown workspace ID, or a misspelled model name, raises no error and matches no data. The legacy Usage and Cost API was stricter and returned an error for an unknown API key or workspace ID.